A junior backend engineer on his first night of pager duty sees a service go down and wonders which signs would tell him it ran short of memory.

The sample runbook `managed_agents/example_data/sre/runbooks/oom.md`, part of the example data for the Claude Managed Agents cookbooks in Anthropic's claude-cookbooks repository, names three symptoms of an out-of-memory (OOM) kill in Kubernetes. The container exits with code 137. The word `OOMKilled` appears in the pod events. The application logs contain heap-exhausted errors.

Each sign turns up in a different place, so he checks three things: the container's exit code, the events recorded for the pod, and the application's own log output. In the runbook these symptoms only open the investigation. Its triage still begins by confirming that the kubelet OOM killer, and not an application-level limit, caused the kill.